`api_key_sensitive_actions_disabled` is an Admin API error code that arrives with a 403 status in the response's `error.details.error_code`. It means an API key was sent for a sensitive action, a request in a Claude Console organization that can change access, weaken protections or move data. Send an access token instead and unset `ANTHROPIC_API_KEY`. Unsetting matters because the SDK and the `ant` CLI send the key when both credentials are set.